Before digging through two years of folders, Nikhil, a JD student, wants to know what his old documents will actually be used for in the claude-for-legal law-student plugin.

They are collected in Part 4, "Materials", of `/law-student:cold-start-interview`, the plugin's setup interview. The part runs three to five minutes and gathers what the skill calls seed docs, the student's materials that later skills learn from. Four skills draw on them:

- `/law-student:outline-builder` picks up his outline format and depth.
- `/law-student:exam-forecast` finds professor patterns in past exams.
- `/law-student:legal-writing` learns his writing voice from graded essays.
- `/law-student:irac-practice` uses the feedback patterns.

Nikhil can paste or link the documents when Claude asks. If he shares fewer than 10 items, his profile carries a LIMITED DATA flag and outputs are thinner until he adds more.